# Questions from Claude Code users about the Plugin recommendation dialog

**Why did this dialog appear?**
A command that Claude ran printed a `<claude-code-hint />` tag, a line that a CLI uses to suggest its plugin from an official Anthropic marketplace. Claude Code turned the tag into the **Plugin recommendation** dialog.

**How can I tell which command asked?**
The dialog names the first word of the shell command Claude ran, next to the plugin, its marketplace and its description. Compare the command with the plugin to catch a mismatch before installing.

**What does each choice do?**
**Yes, install** installs the plugin at user scope. **No** declines. **No, and don't show plugin installation hints again** switches off future hint prompts for you. After 30 seconds without an answer, Claude Code counts it as **No**.

**Will it ask about the same plugin again?**
It will not. Each plugin is prompted for once, whatever the answer was. Claude Code also shows at most one such prompt per session and stops after prompting for 100 plugins on a machine.

**A colleague runs the same CLI and never sees the dialog. Why?**
One possible reason is that analytics are off in their session, which suppresses the prompt. That happens, for example, with `DISABLE_TELEMETRY`, `DO_NOT_TRACK` or `CLAUDE_CODE_DISABLE_NONESSENTIAL_TRAFFIC` set, or on a third-party provider such as Amazon Bedrock, where telemetry is opted out automatically.

**Does it appear in cloud or remote sessions?**
The prompt needs an attended session with a local workspace. Sessions started with `--cloud`, sessions serving Remote Control and agent-team teammates never show it.